Post-upgrade testing of a Keycloak realm for self-hosted Claude Managed Agents grants repeats the same tests that were run before first use, and it follows any upgrade. Schedule it for a time when no agent works. Three of the test changes can each stop any agent: changing the MCP server's URL in every scope's mapper, changing the **Custom audience mapping** value, and replacing the executor's claim name. The role removal is the exception.